# How programmatic administration of Claude is organized

Anthropic offers two kinds of Claude organization. A Claude Console organization is for building with the Claude API, while a Claude Enterprise organization is for using Claude apps such as claude.ai. Each has a place where a person manages it by hand: the Claude Console for the first, and Organization settings in claude.ai for the second. Both can also be managed from code.

Management from code follows a fixed order of two steps. A program first needs a credential, and it then uses the API that matches the job. The credentials for this purpose are Admin API keys and tokens, which let a program manage either kind of organization. They have a different purpose from Developer API keys, which call Claude in one workspace or several.

With a credential in hand, the job decides the API. The available choices include the Admin API, the Usage and Cost Analytics API, the Analytics APIs and the Compliance API.

The Admin API deserves particular attention, because it serves both kinds of organization while managing different things in each:

| Kind of organization | What the Admin API manages |
|---|---|
| Claude Console organization | Members, workspaces, and Developer API keys |
| Claude Enterprise organization | Members and groups |

Members appear in both rows. Workspaces and Developer API keys are parts of a Claude Console organization, so they appear in that row. Groups, which connect members to custom roles, are part of Claude Enterprise administration and belong to the parent organization, the container that holds a company's linked organizations. Knowing which kind of organization a program targets therefore tells its author which objects the Admin API will manage.